"The setup call came back clean, so we're done," writes a developer at a campground reservations site. She has just added a credential for her agent's campsite MCP server, and the response showed an issuer URL and no error.

The clean response proves less than she thinks. Her credential is of type `wag`, a workload authorization grant, which is the Claude Managed Agents beta feature (available by request) that lets an agent call an MCP server under its own identity. Creating one never contacts the MCP server, so success shows nothing about whether the server will accept the agent.

The validation endpoint for OAuth credentials is no help here, because it doesn't support `wag` credentials. The test is a real session: start one that references the vault holding the credential, and send a message that requires one of the campsite server's tools.